**I run most Code sessions over SSH. What happens to them when Claude Desktop moves from our cloud provider to Claude Enterprise?**

A Code session on an SSH host migrates only if Claude Code on your computer trusts the matching folder in your home folder. For a session in `/home/alice/work/repo` on the host, that folder is `~/work/repo` locally. Once migrated, it's a session on your computer, not on the host. Some sessions never migrate, even with a trusted matching folder: on a Mac, those in host folders under `/home`, and on any computer, those where you continued an earlier host conversation with `/resume`, plus sessions forked from them. Unmigrated sessions stay on the host and in the data of Claude (third-party), the app on your cloud provider.